# Onboarding notes: background work and visibility in Claude Managed Agents

New on-call engineers should know three additions from October 2026 that affect how agent work runs and how it is watched.

**Dynamic workflows (beta, October 9, 2026).** When a job has many pieces, such as reviewing hundreds of documents, the agent can write a workflow: a program that runs many agents in phases and merges what they produce. The server executes it in the background, and each execution is called a workflow run. An agent has the feature on when requests carry the `managed-agents-2026-04-01` beta header and its `multiagent` field holds:

```json
{"type": "multiagent_20261001", "workflows": {"type": "enabled"}}
```

If a run starts at an unexpected moment, or fails to start when expected, read the agent's system prompt, which is where developers tell it when to begin one. To follow a run, watch for `workflow_run.*` events on the session's event stream.

**Scheduled deployments on AWS (October 14, 2026).** Claude Platform on AWS gained Claude Managed Agents scheduled deployments on this date.

**OpenTelemetry export (beta, October 14, 2026).** This feature traces Claude Managed Agents sessions and Messages API requests in the team's own observability platform. Spans, the units of a trace, have two origins:

- The Claude SDK emits them in Python, TypeScript, C#, Go, Java, PHP, and Ruby.
- The API sends them after someone adds an OpenTelemetry destination in the Claude Console.

When SDK spans are present and API spans are absent, check first whether that destination has been added.